**Q: I'm new to bar prep and assumed "the bar exam" was one test. Why would a study tool care so much about where I'm sitting?**

The `bar-prep-questions` skill (invoked as `/law-student:bar-prep-questions`), part of the Law Student plugin in Anthropic's claude-for-legal GitHub repository, treats the bar as a family of exams. Its reasoning is that rules that are "correct" on one exam are "wrong" on another.

It keeps two issues apart. The first is exam structure, meaning what the student's jurisdiction actually administers. The second is rule content, meaning the places where the majority rule, the Uniform Bar Exam (UBE) default and the jurisdiction's own rule can diverge. Claude is instructed to confirm the structure before generating any questions and not to assume it.